Stitching telemetry events back into readable conversations has become a weekly chore for a developer at a wind-farm maintenance company. The company runs Claude Enterprise, and the developer wants complete Cowork and Claude Code conversations for an internal troubleshooting wiki. The current script gathers prompts and responses from the OpenTelemetry (OTEL) events that both products send to the company's collector.

OTEL can capture prompts and responses, but Anthropic recommends the Compliance API for retrieving the content of Cowork and Claude Code sessions. The Compliance API returns retained transcripts, one per session, from Anthropic after the fact. The developer uses a Compliance Access Key with the `read:compliance_user_data` scope, calls the local session endpoints for sessions on users' machines, and calls the remote session endpoints for Cowork sessions in the cloud. Claude Code cloud sessions aren't returned unless they belong to a project in the new projects experience.